Conditional system sections, such as `if flag: system += ...`, fragment the Claude API prompt cache: each combination of flags renders its own prefix, and caching only matches identical prefixes. A session or user ID interpolated into the system prompt, for instance through a Python f-string, splits the cache in a similar way. Every user then gets a private prefix, and no entry is shared across users.

```python
system = f"Session: {session_id}\n" + base_prompt  # prefix tied to one session
if flag:
    system += extra_section                        # another distinct prefix
```